Deleting Zoom recordings is the permission attached to the OAuth scope `recording:write`, whose account-wide admin form is `recording:write:admin`. Viewing and downloading fall under `recording:read` (admin form `recording:read:admin`), and full recording access falls under `recording:master` (admin form `recording:master:admin`). These descriptions come from `skills/general/references/scopes.md`, the scopes reference in the partner-built Zoom plugin for Claude, which is published in anthropics/knowledge-work-plugins.